**Is there a sensible layout for a rubric that checks a cited report?**

I'm staring at a blank page. My agent writes research briefs with footnotes, and I want the Claude Managed Agents grader to review them. How would you organize the instructions?

The Claude Cookbook's example for Outcomes, the Managed Agents beta feature in which a grader agent checks a writer agent's artifact, divides its rubric into three parts:

1. **Coverage checklist.** Each topic gets a measurable bar, such as a dollar range for installed cost per DC fast-charging stall or station.
2. **Citation check.** The grader runs it on every `[n]` entry in the brief's Sources section, testing whether the URL fetches, the quote matches and the passage supports the claim.
3. **Output format.** The rubric mandates the shape of the grader's feedback: a score line, then one bullet per failure.